Three common tasks around Claude API traffic in Go each map to one function in the Anthropic Go SDK's `option` package. To substitute your own `http.Client` for the default, use `option.WithHTTPClient`. To add middleware to requests, use `option.WithMiddleware`. To get help while debugging, try `option.WithDebugLog(nil)`, which can be attached to one call, as shown here with `params` as the message parameters:

```go
message, err := client.Messages.New(context.TODO(), params, option.WithDebugLog(nil))
```